For creating a Cloud SQL for PostgreSQL database, connecting to it, and working with the data it holds, the Claude plugin marketplace lists a plugin meant for those tasks. That plugin is named Cloud SQL PostgreSQL. The marketplace marks it as Anthropic verified, and its stated scope includes interacting with the database itself as well as with its data.